Anthropic's privilege-log-review skill, in the litigation-legal plugin of the claude-for-legal repository, covers limits on using discovered documents outside England & Wales in two brief points. For the US, it says that protective orders and Rule 26(c) may impose restrictions on how documents obtained in discovery are used, and it directs that the order be checked. For other jurisdictions, it says that similar restrictions commonly apply and that the local rule should be checked.